A task budget on the Claude API tells Claude how many tokens an agent loop has, which lets it pace a whole task. The budget is a target and not a cap. That sets it apart from `max_tokens`, a hard limit on thinking and text that applies separately to each request. Both are ways of controlling what Claude's thinking costs.